Wen operates a coding-practice site. Each student's agent must do its work inside that student's own container, while the Node server that coordinates everything stays on a separate host. Her first idea was to install the entire application in every container.

The TypeScript Agent SDK drives a Claude Code process, and the `spawnClaudeCodeProcess` option lets her decide how that process is started. It takes a custom function with the signature `(options: SpawnOptions) => SpawnedProcess` and is undefined by default. Supplying it is the way to run Claude Code in VMs, containers, or remote environments.

```typescript
query({
  prompt: "Review my exercise",
  options: {
    // launchInContainer is Wen's own function; it returns a SpawnedProcess
    spawnClaudeCodeProcess: (options) => launchInContainer(studentId, options),
  },
});
```